Sessions in Claude Managed Agents cannot start without an existing agent to point at. The choice of model, the system prompt and the tool list are defined on that agent, in the Anthropic Go SDK fields `Model`, `System` and `Tools` of `anthropic.BetaAgentNewParams`. The order of operations follows from this: define the agent, keep its ID, then open sessions with `client.Beta.Sessions.New`. For Go code that provisions its own agent, the sequence therefore begins with `client.Beta.Agents.New`.